**Claude Models on Google Cloud (Anthropic managed) as a gateway upstream**

Claude Models on Google Cloud (Anthropic managed) is the Claude API operated by Anthropic and reached through your own Google Cloud project. A Claude apps gateway, which is configured by one YAML file conventionally named `gateway.yaml`, can forward model requests to it. You add an entry to the `upstreams` section, the list that defines where inference goes, and set its provider to `anthropicGoogleCloud`. The gateway replicas need Claude Code v2.1.307 or later.

```yaml
upstreams:
  - provider: anthropicGoogleCloud
    project_id: example-prod
    workspace_id: wrkspc_01ABCDEFGHIJKLMN
    auth: {}
```